**Timeline of a demand letter under `/demand-draft`**

This sequence follows one letter through `/demand-draft`, a skill in the litigation-legal plugin from Anthropic's claude-for-legal GitHub repository. The placeholder `[slug]` is the short name of the letter's folder under `demand-letters/`.

**Reading the intake.** The skill begins by loading `intake.md` for the slug. If the intake turns out to be thin, Claude is told to return the user to `demand-intake`. Rewriting it is outside the skill's job, because a draft can be no better than the intake behind it.

**The pre-draft gate.** Next comes a checklist covering privilege, admission risk, accord-and-satisfaction, FRE 408 posture, waiver, tone and factual accuracy. The skill counts bypassing this gate among the things it does not do. A run with `--skip-gate` still leaves a trace, as Claude is told to record the skip and its reason in the draft file.

**Drafting.** The letter is reviewed in chat and, after approval, written as `draft-v[N].docx`. A post-send checklist, `checklist.md`, follows.

**The matter offer.** With both files written, the skill has Claude apply a materiality heuristic and ask whether to create a tracked matter in `~/.claude/plugins/config/claude-for-legal/litigation-legal/matters/_log.yaml`.

**Revisions after sending.** A sent draft is never overwritten. Changes made later are saved under a new version name, for example `draft-v2.docx`. The skill keeps every sent version because that history is the record of what the counterparty received.